**Q: Gateway logs are full of Claude Code requests. How do I tell who sent what, and which ones belong together?**

Two pieces of information answer that. The credential on a request identifies the developer, and the `x-claude-code-session-id` header groups requests by Claude Code session.

This is also the final step in verifying an LLM gateway rollout. Start `claude` on a developer machine, send a message, and then look for that message in the gateway's logs, using the credential to find the developer and the header to find the session. If a feature fails during the test, check your gateway against the gateway requirements for Claude Code.